# How to run a first skill evaluation with skill-creator in Claude Code

The skill-creator plugin automates a comparison loop inside Claude Code, testing how Claude performs with a skill and without it. The steps below evaluate an existing skill named `summarize-changes`.

**1. Install the plugin.** In a terminal, run `claude` to start Claude Code, then type this at its prompt:

```text
/plugin install skill-creator@claude-plugins-official
```

In the VS Code extension or the desktop app, install skill-creator from the official marketplace.

**2. Let the reload finish.** An install summary that says `Run /reload-plugins to apply.` is followed by a reload that Claude Code runs on your behalf. Should that reload warn that your next message would re-read the conversation, enter `/reload-plugins --force`. The plugin's skills are then available in the session you have open.

**3. Ask for the evaluation.** A plain request to Claude starts it:

```text
evaluate my summarize-changes skill with skill-creator
```

**4. Write test cases.** The plugin guides you through this step. Prompts, input files and expected behavior are saved to `evals/evals.json` inside the skill directory.

**5. Wait for the runs and the grades.** Every test case gets its own subagent, which means each run begins with a clean context. Token count and duration are recorded for the runs. Each assertion is then checked against the output, and the pass or fail result goes into `grading.json` along with the evidence for it.

**6. Review the outputs yourself.** The review viewer opens an HTML report. Inspect each output there and record qualitative feedback, which the next iteration of the loop reads.